**Weird one: the Admin API gives me a different name for a role than what I see in claude.ai. Same role, I'm fairly sure. Is that a bug in Claude Enterprise?**

It's probably expected behavior. A custom role's name lives in the `display_name` field of the role object. When Anthropic provisioned the role, `display_name` can differ from the label that claude.ai shows, and Anthropic might also change the name later.

So use `display_name` when you need something for a person to read, and don't rely on it to identify the role over time. For a lasting reference, save the role's `id`, a value such as `rbac_role_01CdEfGhIjKlMnOpQrStUv`. You can fetch the current name from that `id` when you need it, with `GET /v1/organizations/rbac_roles/{rbac_role_id}` and a key that has the `read:members` scope.